**Effective cap resolution in the Claude apps gateway**

A developer's effective cap is the spend limit that the Claude apps gateway actually applies to them. It is resolved for each period (daily, weekly, monthly) in this order:

1. A per-user override.
2. The most restrictive of the developer's group caps, or the least restrictive when `admin.group_limit_mode: max` is set.
3. The org default.
4. Unlimited.

A per-user override thus takes precedence over group caps, and group caps take precedence over the org default.